A nonprofit's volunteer coordinator has Slack admin rights and is tidying up installed apps. The developer who manages Claude for the organization wonders whether the lock he turned on protects the workspace if she removes Claude's app.

It doesn't. Claude Tag read-only mode, which belongs to the Claude Tag API (beta, Claude Enterprise organizations only), refuses disconnecting a Slack workspace or Enterprise Grid in claude.ai, even for an organization owner. Uninstalling Claude's Slack app is a separate action, and the mode allows it. An uninstall can disconnect the workspace and delete the workspace's data.

The two actions look similar but get opposite results: the claude.ai disconnect is refused, and the Slack uninstall goes through. He should warn the people who can uninstall the app, since read-only mode won't stop them.